The `resources/list` result in the Model Context Protocol (MCP) 2026-07-28 specification MAY vary by the authorization presented on the request. A server can, for example, return only the resources that the caller's granted scopes permit. This is compatible with the rule that the set MUST NOT vary per connection or as a side effect of other requests on the connection, because credentials count as per-request input and not as connection state.